**I want Claude Code to always follow our naming conventions. Where can I read its system prompt so I can edit that in?**

You can't read it, because Claude Code's system prompt isn't published. You also don't need it for this. Claude Code gives you two supported ways to supply standing instructions, meaning directions that Claude should keep following as it works. One is to write them in `CLAUDE.md` files. The other is to pass them with the `--append-system-prompt` flag. Your naming conventions can go in either place.